A freelance designer bills a dozen clients a month. She drafts each bill to a client, finalizes it, sometimes applies a credit, records payment, and keeps a PDF copy. She wants to know whether Claude can reach each step through one accounting plugin.

The Jaz Accounting plugin's Claude marketplace listing includes these invoice tools:

```
list_invoices
search_invoices
get_invoice
create_invoice
update_invoice
delete_invoice
pay_invoice
finalize_invoice
apply_credits_to_invoice
download_invoice_pdf
```

By name, they cover finding invoices, creating, updating and deleting them, finalizing and paying them, applying credits, and downloading a PDF. Her routine maps onto `create_invoice`, `finalize_invoice`, `apply_credits_to_invoice`, `pay_invoice` and `download_invoice_pdf`. Jaz Accounting also lists a separate tool for bills, `list_bills`.